A special education co-teacher is handed a below-level version of a history task that is simply the same reading cut in half. She doubts it moves anyone toward grade-level work.

Rule R3, teach-up via prerequisites, in the social studies reference of Anthropic's `k12-lesson-differentiation` skill shares her doubt. It says below-level scaffolds route students up to grade-level work and are not "just easier." Its good example: "Below-level uses a guided annotation frame (SOAPS) scaffolding the sourcing routine; students apply it to the same grade-level source task." SOAPS stands for Source, Occasion, Audience, Purpose, Subject. Its bad example: "Below-level uses a shorter text / simpler vocabulary / fewer sources." The rule grounds scaffolds in two default prerequisites, content vocabulary and sourcing as a taught routine.